A document-summarization company keeps a homemade allowlist in its code so that no engineer accidentally calls a model on Amazon Bedrock that stores requests. Its AWS account for eligible customers has zero data retention (ZDR) for end customers, and runs in two regions.

Amazon Bedrock can enforce this itself. With the account's retention mode set to `none`, it blocks any model that would store requests or responses. The mode is set in each AWS region in use, and only in accounts that have ZDR. On `bedrock-runtime`:

```bash
aws bedrock put-account-data-retention --mode none --region us-east-1
```

Models get checked beforehand, with the request under "Check a model's effective mode and allowed modes" in AWS's data retention guide. That request exists only on the `bedrock-mantle` endpoint. A model whose `allowed_modes` includes `none` is usable with ZDR. Accounts or projects serving Claude Fable keep their current mode.